A QA engineer's script connects to her Claude Code session, runs a test suite that takes several minutes, and then tries to write the summary. By then the connection is dead and the summary never shows up.

The order of steps is the problem. The script is posting to the session's inbox socket, the endpoint that cross-session messaging uses for delivery (Claude Code v2.1.224 or later on macOS and Linux, v2.1.234 or later on native Windows). Claude Code closes any connection to that socket that hasn't sent a complete line within 30 seconds.

She rearranges the script so that the slow work comes first. It runs the test suite, captures the output, and builds the message. Only when the message is ready does it open the connection to the path in `CLAUDE_CODE_MESSAGING_SOCKET` and send it.